# Design note: an internal lookup tool for Claude API service accounts

This note plans a small tool that shows one Claude API service account, using the Get Service Account endpoint, `GET /v1/organizations/service_accounts/{service_account_id}`. The tool authenticates with an OAuth access token scoped to `org:admin`, since the endpoint refuses Admin API keys.

**Inputs.** The tool asks the user for one value, because the endpoint has exactly one path parameter: the string `service_account_id`. The `anthropic-version` header is an optional string, so the tool can treat it as a setting and need not prompt for it.

**Display.** The endpoint answers with a `ServiceAccount` object, and the layout follows the fields of the example 200 response. A summary panel shows `id`, `name`, `description`, `type` and `organization_role`. A history panel lists `created_at`, `updated_at` and `archived_at` beside `created_by_actor_id`, `updated_by_actor_id` and `archived_by_actor_id`.

**Test fixture.** The example response supplies test values: `"name": "ci-deploy-bot"`, `"type": "service_account"` and `"organization_role": "admin"`. The date parser should handle timestamps in the form `"2024-10-30T23:58:27.427722Z"`.

**Out of scope.** The tool does not present itself as an authorization report. A service account is only an identity, consisting of a name and the organization it belongs to. Its authorization lives on the things that reference it, which are federation rules. Users who need that picture are directed to the rules that point at the account.